**How to go from an active alert to a detection rule with the JupiterOne connector**

The JupiterOne connector in the Claude marketplace supports alert triage, J1QL queries against the asset inventory, entity type exploration, and the creation and evaluation of detection rules. It also covers integration ingestion status and dashboard building. The steps below are one possible path through the alert, query and rule tools, requested in natural language.

1. **Retrieve the alerts.** The tool `get-active-alerts` returns active alerts, which is the starting point for triage.
2. **See what entity types exist.** Use `list-entity-types` to explore the entity types before querying.
3. **Query the inventory.** J1QL queries, which search the JupiterOne asset inventory, run through `execute-j1ql-query`.
4. **Check the existing rules.** The connector offers `list-rules` and `get-rule-details` for this.
5. **Create or revise a rule.** A new rule uses `create-inline-question-rule`, and a change uses `update-inline-question-rule`.
6. **Evaluate it.** Run `evaluate-rule`.
7. **Look at the evaluations.** Three tools concern evaluations: `list-rule-evaluations`, `get-rule-evaluation-details` and `get-rule-evaluation-query-results`.

One condition applies at all seven steps. According to JupiterOne's listing, every action runs with the user's existing JupiterOne user permissions. That statement covers reading alerts in step 1 just as it covers creating a rule in step 5, so the permissions already attached to the person's JupiterOne user govern the whole sequence.